`/diff` is the command in Claude Code, Anthropic's agentic coding tool, that toggles the diff panel added in version 2.1.260. The panel opens beside the conversation in fullscreen mode and shows the user's uncommitted changes as Claude edits. Version 2.1.260 made a second fullscreen change as well: `ctrl+l` / `cmd+k` began clearing the transcript view the way a terminal `clear` does. Earlier messages can still be seen by scrolling up.